**Q: I fetched a Claude Tag Bundle by its ID through the Organization API, but I can't see its repos or plugins in the response. Where are they?**

Get Bundle in Anthropic's beta Organization API returns the Bundle itself and leaves out what the Bundle grants:

```
GET /v1/organizations/claude_tag/bundles/{bundle_id}
```

Each kind of grant has its own read endpoint. Get Bundle Plugins returns the Plugins, Get Bundle Repositories returns the GitHub repositories, List Bundle Credentials returns the credentials without any secret, and List Bundle Domains returns the domains. Their paths add `/plugins`, `/repositories`, `/credentials`, and `/domains` to the Bundle's path. Seeing all four kinds of grant for one Bundle therefore takes those four requests.